A developer's hotel concierge bot retries whenever a request errors. Sometimes a guest's question then appears twice in the conversation.

On a message thread (beta) in the Anthropic Go SDK, a conversation kept on the server, the right retry depends on whether the thread kept the message. If `Send` or `SendStreaming` fails and `thread.Messages()` is longer than before the call, the thread kept it. He then calls `Send` with no messages, because sending the message again would repeat it. Otherwise he makes the same call again.

```go
before := len(thread.Messages())
reply, err := thread.Send(ctx, params)
if err != nil {
	if len(thread.Messages()) > before {
		reply, err = thread.Send(ctx, anthropic.BetaMessageThreadSendParams{})
	} else {
		reply, err = thread.Send(ctx, params)
	}
}
```

Per-call values must be passed again after a failed call.